Tomás manages Claude Desktop on third-party (3P) for a design agency, and his `inferenceModels` list mixes `global.anthropic.`, `us.anthropic.`, and `eu.anthropic.` IDs. He noticed that a scheduled task saved on a `global.anthropic.` model ran once on an `eu.anthropic.` model, and he suspects a bug.

That behavior is expected. In Claude Desktop 20.10192.0 or later, the app can move work to another listed model without asking, and it reads the region or gateway route from the parts of the ID around the model's name. Work on a `global.anthropic.` model has no region restriction on such a move: it can switch to any ID in the list. This holds in both switching cases, when the model is overloaded and when the model leaves the list. Work on an `eu.anthropic.` model is treated differently during an overload, because it continues only on other `eu.anthropic.` IDs.